"No, we haven't published anything," a chemist tells the IP paralegal at her company. The paralegal doubts that one general question has uncovered everything and wants a list of what to probe.

The `/ip-legal:invention-intake` skill, in the ip-legal plugin of Anthropic's claude-for-legal repository, supplies one. Because an earlier disclosure can bar a patent or start a clock, its bar-date screen has Claude ask specifically about:

- papers submitted to journals or conferences (submission is not publication, but the journal's policy and any posted preprints must be checked)
- talks at conferences, meetups or internal company events open to non-employees
- posts to public repos, blogs, social media or forums
- product releases, even in limited beta
- sales activity, including quotes, RFP responses and offers for sale
- disclosures to investors or board members who are not under NDA

Going down the list, the chemist remembers a preprint and a meetup talk.